`1m`, `1h` and `1d` are the accepted values of `time_bucket_width` in Claude Platform's Usage and Cost Analytics API (beta), and none of them is applied by default. A request that sets one must include `ending_at` too. The response is made of rows, not buckets. If `time_bucket_width` is absent, the API produces one row for each combination of `group_by[]` values, and that row covers the entire range.

```
GET /v1/organizations/analytics/usage?starting_at=...&ending_at=...&time_bucket_width=1h
```